**What does it look like when an MCP server returns a file's text and also says how long I can cache it?**

Both arrive in the `result` of the `resources/read` response. In the Model Context Protocol (MCP) 2026-07-28 schema:

```json
{
  "jsonrpc": "2.0",
  "id": "read-resource-with-ttl-example",
  "result": {
    "resultType": "complete",
    "contents": [
      {
        "uri": "file:///project/src/main.rs",
        "mimeType": "text/x-rust",
        "text": "fn main() {\n    println!(\"Hello world!\");\n}"
      }
    ],
    "ttlMs": 60000,
    "cacheScope": "private"
  }
}
```

The resource data is in the `contents` array, here one entry with `uri`, `mimeType` and `text`. `ttlMs` is a hint in milliseconds: with 60000, the client SHOULD consider the result fresh for 60 seconds after receiving it. `cacheScope: "private"` means the response MAY be cached and reused only within the same authorization context, so a different access token requires a different cache.